The records covered by `read:compliance_user_data`, a Compliance API scope (permission) for an Enterprise Admin API key, come in five groups: chats, files, projects, and artifacts; session transcripts; organization users; user preferences, which are in beta; and group members. Access to every group depends on the Compliance API being on. The scope only reads, and deletion belongs to the separate `delete:compliance_user_data` scope.